Apollo selected Claude for its sales engagement platform through a blind test designed by Tyler Phillips, its AI Product Lead. "We conducted a blind test, evaluating models across four metrics: accuracy, clarity, relevance, and tone," Phillips said in Anthropic's customer story. Apollo had initial concerns about cost because of its high messaging volume, but the results were decisive: Claude 3.5 Haiku won with a 76% preference rate among Apollo users.